**Q: Who's supposed to fix the invalid managed hook warning in Claude Code? One of my lines says "parent managed settings" and I have no idea where that lives.**

Responsibility follows the source named on each line under `Managed settings contain invalid entries, including PreToolUse/PermissionRequest hooks that are NOT loaded`, the stderr block a `-p` run prints when a managed settings source holds a hook entry Claude Code can't load.

* A line whose source is `parent managed settings` came from the application that launched Claude Code, which passed the entry in as parent settings. Report it to that application's developer.
* If you administer the named source, fix or remove each entry the block lists.
* In any other case, send the block to your administrator.